**Dropping a few cases in round five to save money?**

Money is running short late in an eval hill-climb on a Claude API app, and quietly skipping some cases would stretch it. That is ruled out, because the default is an identical case set in every round, with no unannounced subsetting. Savings are supposed to come from choices the user makes openly: running fewer rounds, repeating each pass fewer times, grading with a less expensive model, or agreeing to a trimmed set. These four options are the loop's cost levers.